**Four wrong assumptions about the Anthropic Java SDK, corrected**

Developers who call the Claude API from Java can carry over expectations that the Anthropic Java SDK does not meet.

*"If `create()` returned, the response has the right shape."* A successful return does not prove that. By default the SDK throws nothing when a response fails to match the expected type, and `AnthropicInvalidDataException` arrives only when code directly accesses the property in question. For an upfront check that the entire response is well-typed, chain `validate()`, where `client` is an `AnthropicClient` and `params` is a `MessageCreateParams`:

```java
Message message = client.messages().create(params).validate();
```

*"An absent field and a null field are the same."* The class `com.anthropic.core.JsonField`, which represents a property's raw JSON value, keeps them apart. `isMissing()` means the JSON response did not contain the property, and `isNull()` means the property was there with a literal null. Past those two cases, `asString()` yields an `Optional<String>` that tells whether the value came as a string, and `asNumber()` and `asBoolean()` are among its siblings.

*"A visitor skips the types it doesn't implement."* A `JsonValue.Visitor` dispatches on the JSON type of a raw value. Each method left unimplemented, whether `visitMissing`, `visitString`, `visitArray`, `visitObject` or another, delegates to `visitDefault`, and `visitDefault` throws unless it has been overridden.

*"An HTTP-type proxy can't handle HTTPS calls."* A `Proxy.Type.HTTP` proxy given to the client builder's `proxy()` method carries HTTPS requests as well. A proxy that asks for a password needs one more builder call, `proxyAuthenticator()`, next to `proxy()`.